**Answering a tool request that never produced a result**

Even a rejected tool call must be answered, because the Anthropic Messages API expects one `tool_result` for every `tool_use` block. The TypeScript MCP (Model Context Protocol) tutorial client, docs version 2026-07-28, fills the gap with a block that names the tool, quotes the error message and is flagged as an error:

```typescript
{
  type: "tool_result",
  tool_use_id: toolUse.id,
  content: `Tool call ${toolUse.name} failed: ${error.message}`,
  is_error: true,
}
```

A guard, `if (!(error instanceof ProtocolError)) throw error;`, rethrows everything else, so only one thrown error type gets this treatment: the `ProtocolError` from `callTool`.